After months of weekly runs, a legal assistant at a software company finds a long list of date-named directories full of old emails to outside law firms. She wants to tidy the workspace but worries about removing something the attorneys' tools still depend on.

These directories come from the `litigation-legal` plugin in Anthropic's claude-for-legal repository. Each run of `/litigation-legal:oc-status`, the command that drafts status requests to outside counsel (OC), writes to a folder dated by day in `oc-status/`, and the old folders accumulate. The folder's `_README.md` says nothing needs them after OC has responded and the matter history is updated. Its housekeeping advice reads: "Feel free to delete older than 30 days."

Following that advice, she confirms that the firms have replied and the matter histories are current, then deletes the dated folders older than 30 days.